`rendered.yaml` is the review file produced just before installing Anthropic's MCP tunnel Helm chart (Claude Platform research preview), in programmatic-access and manual mode alike. After the manifests in it are checked, the install reuses the release name, chart address and version.

```bash
helm template mcp-tunnel \
  oci://us-docker.pkg.dev/anthropic-public-registry/charts/mcp-tunnel \
  --version 2.1.0 \
  -n mcp-tunnel \
  -f values.yaml > rendered.yaml

helm install mcp-tunnel \
  oci://us-docker.pkg.dev/anthropic-public-registry/charts/mcp-tunnel \
  --version 2.1.0 \
  --namespace mcp-tunnel --create-namespace \
  -f values.yaml
```